A freight planner named Tomasz is about to route cargo by sea. Before he commits, he has several questions at once: what is happening in the news, how risky the destination country is, whether there is fighting nearby, whether a narrow shipping passage is in trouble, whether a storm or earthquake matters, and how markets look.

Each of these questions matches a subject covered by the World Monitor plugin for Claude. The plugin provides six kinds of information from the World Monitor MCP server: world news briefs, country risk, armed conflict, maritime chokepoints, natural hazards and market snapshots. Maritime chokepoints are the narrow sea passages that shipping has to pass through.

Tomasz can take his shipping-lane question to the maritime chokepoint coverage, his storm question to natural hazards and his destination question to country risk, all through the one plugin in Claude.